A site reliability engineer built a small dashboard for a long-running agent. A remote service showed as connected all morning, and now it appears to be waiting again. Nobody on the team changed a setting.

The agent uses the Claude Agent SDK, and the service is a remote Model Context Protocol (MCP) server that supplies external tools. A remote server's status can change after it has reported `"connected"`: Claude Code moves it back to `"pending"` while reconnecting. A later call to `mcpServerStatus()` in TypeScript, or `ClaudeSDKClient.get_mcp_status()` in Python, can therefore return `"pending"` for a server seen as connected earlier, with no configuration change.

The dashboard should keep polling and not count this state as a failure. If five reconnection attempts fail, the status becomes `"failed"`, or `"needs-auth"` when the server needs authorizing again.